Three engineers at a language tutoring app keep arguing over spreadsheets of Claude API timings. One prefers the fastest setup, another the cheapest, and the third doubts that any gap is real. They have an eval and a budget, but no agreed way to pick a winner.

A measured latency search, which compares many changes on an eval in stages, settles five decision rules before the first comparison:

1. Which wait is being shortened, and at what percentile.
2. What clears the quality bar, with its number.
3. The cost limit per task.
4. What counts as a difference in seconds.
5. How a tie is settled.

The team runs its current setup twice over the same tasks to learn the noise, fills the numbers into these rules, and writes them in the report file.